Software Engineering and Cybersecurity, the two sections that discuss incident "INC-2023-Q4-011", came out on top once a query that had failed with semantic search alone was run through keyword search. Unrelated content such as Financial Analysis gave way, since text with the exact ID was prioritized over text that might be related only in meaning. The algorithm that produced this ranking, in the retrieval-augmented generation (RAG) example from the Claude Academy course "Claude with Amazon Bedrock", was BM25 (Best Match 25).